**Mounting a public GitHub repository in a Managed Agents session**

A public GitHub repository could be mounted in a Managed Agents session with no token supplied once release 0.125.0 of the Anthropic TypeScript SDK came out on 2026-09-10. The field that could be left out for such a repository was `authorization_token`. Tool permissions for Managed Agents were extended on the same date with an addition called auto mode.